**Q: I advise a student club, and we'd like members to finish Anthropic's AI course for students before our next meeting. A colleague told me it's about an hour and a half. Is that right?**

Allow about twice that. AI Fluency for students on Claude Academy takes about 3 hours and contains 5 lessons and 1 quiz. The figure your colleague gave matches a different course, AI Fluency for educators, which has 4 lessons and 1 quiz and runs about 1.5 hours. Both appear under "Start here" in the Claude for higher education collection, where the student course, at 3 hours, is the longest of the three starting courses.